**Seeing the exact response an MCP client will get**

Knowing precisely how a resource's response is structured helps when writing the Model Context Protocol (MCP) client that reads it. One click on the resource in a browser-based testing tool shows that structure. Reading `docs://documents`, for instance, can return a JSON list of file names such as `deposition.md` and `plan.md`. A resource with a static URI (a direct resource) is found under "Resources", and one that takes parameters (a templated resource) appears under "Resource Templates". The tool with these two lists is the MCP Inspector.